An agent that writes furniture assembly manuals passes each finished chapter to a save tool. Long chapters sometimes get cut off at the output limit, and on one odd input the agent kept calling tools for far more rounds than expected. The developer's workaround is to restart the whole job.

Both problems have controls in the Claude SDK tool runner, the beta helper that runs the tool-calling loop on the Messages API. The runner allows per-turn retries and parameter changes. When a turn is truncated, increase `max_tokens` and re-run that turn, leaving the earlier work in place.

The second control applies to the loop as a whole: set `max_iterations` to bound it. One caveat concerns Ruby. If code takes over a turn with `runner.feed_messages(...)`, `max_iterations` doesn't count those turns, so the code has to count them itself.